Porting Claude Messages API streaming code among Python, TypeScript, and Ruby leaves the opening call alone, since the Anthropic SDK for each of them names it `.stream()`. Python supports both sync and async streams, and both Python and TypeScript have more than one way to stream. What changes is how the finished `Message` is retrieved. Ruby code reads `stream.accumulated_message`, Python code calls `stream.get_final_message()`, and TypeScript code calls `stream.finalMessage()`.